### `Gateway refused the request` in Claude Code

Claude Code shows this error when you are signed in through a Claude apps gateway and a request comes back with a 403:

```text
Gateway refused the request · signing in again won't change this — check with your gateway administrator · API Error: 403 ...
```

The refusal came from the gateway itself or from the upstream behind it. A new sign-in has no effect on it. Ask your gateway administrator to look up the request; the `API Error:` tail at the end of the message carries the refusal that the gateway returned.